Frontend UI work on the Canopy project management app has to wait until the shared contract (Phase 1) and the infrastructure and backend (Phases 2a and 2b, which may overlap) are done. Monorepo setup comes earlier as Phase 0, the frontend follows as Phase 3, and Integration + Polish closes the work as Phase 4. The coding agent is instructed to take the phases in sequence. Across them run 49 steps, which make up the implementation order in `prompts/canopy/BUILD_PLAN.md`, the Canopy build plan in Anthropic's archived re:Invent 2025 demo repository.